**`file_policy` absent versus present**

`file_policy` (TypeScript: `filePolicy`) decides how the browser toolset, in beta in Anthropic's Python and TypeScript SDKs, treats Claude's uploads. Leave it out, and the SDK refuses each upload that gives a path or a document ID. Pass the shipped policy, `BetaLocalFilePolicy` in Python or `BetaNodeFilePolicy` in TypeScript, and the SDK resolves every upload path, following symlinks along the way. A path that resolves to somewhere outside the upload roots, the directories you allowed for uploads, is refused.